**If nobody has told it where our ERP keeps revisions, I'm guessing Claude isn't supposed to work it out from the part numbers. Is that right?**

That's right. In the Claude for Manufacturing plugin, the `supplier-quote-request` skill takes the location of the revision on the ERP item master from the profile's `### ERP scope` section. That setting allows three answers: a named field, the item-ID suffix together with its pattern, or not in the ERP at all. The location is never inferred. When no setting exists, the skill tells Claude to say two things: that the ERP's revision location is not set, and that the revision check could not use the ERP. An item-ID suffix is therefore read as a revision only when the profile says that is where revision lives.